**Q: I only built up and down scrolling into my Claude browser executor. A wide table just broke it. What did I miss?**

You're missing two directions. The `scroll` member of the browser use tool (`browser_toolset_20260801`) takes a `scroll_direction` of `"up"`, `"down"`, `"left"`, or `"right"`, and it scrolls at the viewport coordinate given in `target`. Its optional `scroll_amount` is measured in scroll-wheel notches from 1 to 10, with 3 as the default when it's omitted. Validate that range in your executor, since the API states it to Claude without enforcing it.

There's also a second scrolling member to implement. `scroll_to` takes an element reference instead of a coordinate and brings that element into view.